# Questions About the Products Step in the Claude for Government Setup Wizard

The Products step is one part of the organization setup wizard that organization owners use in Claude for Government. These answers cover how it behaves.

**What counts as a product here?**
The step lists the Claude products that your members sign in to. Claude Desktop, Claude Code, and Claude for Microsoft 365 are examples. Each has a switch.

**What does turning a switch on do?**
It allows members of your organization to sign in to that application. One exception applies: if your tenant administrator has turned the product off for the entire tenant, your switch does not open it to your members.

**I enabled Claude Code, but members still cannot sign in to it. What should I check?**
Ask your tenant administrator whether Claude Code is turned off tenant-wide. The organization-level switch permits sign-in only when that is not the case.

**Why can't I move one of the switches?**
A product that is not available still appears in the list, but its switch is disabled and a note beside it says to contact Anthropic.

**Is this step marked as required?**
No. The wizard's step list labels Products as **Optional**.

**Can I change my selections after setup?**
Yes. The product switches can be changed later from the Config page. An owner might turn on only Claude Desktop in the wizard, for instance, and then enable Claude for Microsoft 365 from Config at a later date.